**Q: Claude Code greets me with `Screen reader mode is off: project settings can't turn it on`. I do need the mode. What now?**

That line means the project asked for screen reader mode and nothing else turns it on. Claude Code ignores the request when it comes from the project's `.claude/settings.json` or `.claude/settings.local.json`. Choose one of these methods instead:

- Start Claude Code with `claude --ax-screen-reader`.
- Set `CLAUDE_AX_SCREEN_READER` to `1` in your shell.
- Add `"axScreenReader": true` to your user settings file, then restart Claude Code.

Once the mode is on, a confirmation line such as `[Screen Reader Mode: on via settings]` appears at startup in place of that message.